**Q: I always run `/reload-plugins` after installing a Claude Code plugin. That's still required every time, isn't it?**

Not every time. Since Claude Code 2.1.221, plugins installed from `/plugin` activate immediately when that is safe, instead of always requiring `/reload-plugins`. The release made three other plugin changes. `/plugin install` refreshes a stale marketplace catalog and retries before it reports a plugin as not found. Plugins can use `"."` as a `skills` path. Finally, `claude plugin validate` warns when a marketplace or plugin name would be rejected by Claude Desktop's managed marketplace sync.